**Do monday's agents run on Claude? And do they know anything about my projects?**

Yes on both points, going by monday's Claude Marketplace listing. It states: "With Claude models, monday’s agents work right where your work lives, so they already know your projects, owners, and deadlines." The reasoning in that sentence is about location. Because the agents operate in the same place as the customer's work, they already have three kinds of context: what the projects are, who owns them, and when things are due. The listing refers to "Claude models" in general and does not name a particular model version. It also says the customer decides what AI can access.